**I'm writing a state machine for Managed Agents workflow runs. Can I assume the order is always running, idle, running, ended?**

No. In Claude Managed Agents (beta), a workflow run is background work that the session's agent starts. `workflow_run.status_running` is emitted when the run starts to execute and each time it resumes after being idle. `workflow_run.status_idle` is emitted each time the run goes idle, whatever the cause. Both can therefore repeat.

Two cases break your sequence. A run that starts idle emits `workflow_run.status_idle` first, ahead of any running event. A run that ends while idle goes from that idle event to `workflow_run.status_ended` with no `workflow_run.status_running` in between. Allow idle as the first status, and allow a direct transition from idle to ended.